A property manager notices that several tenant reports of leaks were never acted on, although her automated system showed no crash all week. Her contractor built it so that incoming reports are passed to whichever AI agent handles that topic.

The likely place to look is the router. Anthropic's post "Multi-agent coordination patterns," published April 10, 2026, says routing accuracy is critical in the message bus pattern, where agents subscribe to topics and a router delivers matching messages. If the router misclassifies or drops an event, the system fails silently, "handling nothing but never crashing." An absence of crashes therefore doesn't show that her reports were handled.

The contractor might propose letting a language model do the routing. Anthropic's assessment is mixed: LLM-based routers provide semantic flexibility but introduce their own failure modes.